**How user profiles changed in the Anthropic TypeScript SDK, 0.123.0 to 0.126.0**

Passing a workspace to the user profiles methods became possible on 2026-09-15, when Anthropic TypeScript SDK 0.126.0 gave them a `workspace_id` parameter. Five days earlier, 0.125.0 (2026-09-10) had introduced `external_user_details` on profiles and a beta value named `user-profiles-2026-09-04`. The first change in the series, 0.123.0 on 2026-09-01, affected beta user profiles: it brought in `external_user_onboarded_at` and removed a field, so code that used `relationship` had to move to `access_type`.